**Comparison: tool naming patterns in the Unify plugin**

Unify is a Claude marketplace plugin (claude.com/marketplace/plugins/unify) for finding, enriching, and sequencing prospects from 40+ data sources in one chat. Its listed tools have names made of a verb followed by what the verb applies to. Comparing the object-related tools with the agent and standalone tools shows one regular pattern and several exceptions.

| Noun | Create | Get | Delete |
|---|---|---|---|
| Object | `create_object` | `get_object` | `delete_object` |
| Object attribute | `create_object_attribute` | `get_object_attribute` | `delete_object_attribute` |
| Attribute option | `create_object_attribute_option` | `get_object_attribute_option` | `delete_object_attribute_option` |
| Object record | `create_object_record` | `get_object_record` | `delete_object_record` |

All four nouns have the full trio of verbs. The first three rows also grow by extension, since `object` becomes `object_attribute` and then `object_attribute_option`. The record row branches off from `object` separately.

Object records differ from the other three nouns in having a fourth tool, `find_unique_object_record`. No other name in Unify's listed tools begins with `find`.

The agent tools follow a different scheme. There are two of them, `list_agent_runs` and `cancel_agent`, and their verbs, `list` and `cancel`, each appear only once in the tool list. Neither uses create, get or delete.

Two further tools stand alone. The name `get_me` shares its verb with the Get column above but does not refer to an object, attribute, option or record. The name `answer_question` uses a verb and a noun found nowhere else among the plugin's tools.